**Omitting `inference_geo`**

`inference_geo`, the geography pin in the `model` object of a Claude Managed Agents agent, may be left unset. The agent then has no pin, and every model request follows the workspace's default inference geo. The default that counts is the one in effect when each individual request is served, so it is not captured when the agent is saved or when the session starts. This `model` value has no pin:

```json
{"id": "claude-opus-5-6", "effort": "high"}
```